The rounding table in `calculation-standards.md`, part of the Pitch Agent plugin's pitch-deck skill in Anthropic's anthropics/financial-services repository, lists typical conventions that are meant to be adjusted to the magnitude of values and the template style. Market sizes of $10bn or more go to the nearest $1bn, and smaller ones to the nearest $0.5bn or $0.1bn. Size ranges match the precision of their sources. Compound annual growth rate (CAGR) rounds to a whole percent or 0.5%, and market share to the nearest 5% or to match its source. Revenue in $m and multiples take one decimal.